**As far as I know, the server API key is the master credential on self-hosted Claude Managed Agents, so it should log me in to the console too. Correct?**

It doesn't work there. The console, the browser page that your self-hosted server serves, doesn't accept the server API key. Its only way in is the **Continue with SSO** button, which signs you in through your identity provider.

The key has a second consequence in the console. Any agent or session created with it, the quickstart's being a common example, appears only to administrators. Someone signed in with the `developer` or `user` role won't find those items.